**Q: I'm planning a small multiplayer app on Convex, with logins, uploads and some background jobs. Would the Convex Backend plugin for Claude cover that kind of design work, or just the database side?**

It goes beyond the database side. According to its Claude marketplace listing, the Convex Backend plugin, made by Convex, helps Claude design six kinds of things on Convex: schemas, server functions, auth, file storage, scheduled jobs, and real-time multiplayer features. Most of your plan maps onto that list. Logins fall under auth, uploads under file storage, and live play under the real-time multiplayer features. For background work, the listing names scheduled jobs. Schema design is also on the list, alongside server functions.